An auditor reading a row of the tres-recon-gaps dashboard, from the TRES Finance plugin for Claude Code, wants to know why some figures are colored and others faint, and how to grab a wallet's address for her notes.

The Fiat gap (USD) and Token gap values are signed and colored blue or red. The On-chain bal. and Calculated bal. columns are shown in a dim color with no sign. Pending txs displays an amber badge when the count is greater than 0 and "—" otherwise, so a dash means nothing is pending. In the Wallet column, the name sits on top with the short address below it. Clicking that address copies it to the clipboard and shows a toast, a brief notification at the bottom-right.